**Revoking a tool integration partway through a session**

To stop an agent from using an external tool integration in a session on self-hosted Claude Managed Agents 0.20.0, plan on two changes delivered at once. Dropping only one of them fails with `400`, and the agent can go on using the integration. Automation that worked against 0.18.0 may hit this after the upgrade. The two items that a single update must remove are the MCP (Model Context Protocol) server and its toolset.